**The wrong column went into the URL**

A recruiting platform stores each cloud session under its own numeric row number next to the session's real ID. After a refactor, transcript downloads all return 400, and the handler for missing sessions never fires.

The refactor put the row number into the path. In the Claude Compliance API, sessions that run in the cloud are remote sessions, and their transcripts come from this endpoint:

```text
GET /v1/compliance/apps/sessions/remote/{session_id}/messages
```

When `session_id` is not a well-formed `cse_` identifier, the endpoint responds with 400 Bad Request. The 404 `Remote session not found.` covers other cases, such as a deleted session or one that is still `pending`.

Resending the same request does not help. The developer should pass the stored `cse_...` value, which can be confirmed against `GET /v1/compliance/apps/sessions/remote`, and handle 400 in a branch separate from 404.